Deleting a single memory on Claude Platform on AWS uses `DELETE /v1/memory_stores/{id}/memories/{id}`, and the IAM action behind it is `UpdateMemoryStore` rather than `DeleteMemoryStore`. Creating or editing a memory, or redacting a version through `POST /v1/memory_stores/{id}/memory_versions/{id}/redact`, needs that update action too. A principal that only lists or reads what a Claude Managed Agents memory store holds, at its `/memories` and `/memory_versions` paths, needs `GetMemoryStore`.